Fatima likes customizing her tools and installed two Claude Code add-ons that each put a line just over the place where she types. After a turn full of file changes, she saw only one line there and suspected a broken install.

The band above the prompt in Claude Code is shared among mods. Replay Theater, the mod that steps through the last turn's edits, uses it for a hint when a turn ends:

```text
▶ Replay: 5 edits (press r)  [ Replay ]
```

If another mod also draws in that band, only one of them shows. The same repository, claude-code-playground, includes `token-weather`, which draws a live forecast of the context window above the prompt. When the hint isn't the one on display, Fatima has Replay Theater's other entry point: typing `/replay` and pressing Enter.